A company runs one AI agent today and plans to split its work among several specialists next year. The technical lead asks whether expertise packaged now will survive that move.

With Agent Skills, which are modular packages of knowledge, workflows and tool integrations, it can. Anthropic's guide "Building effective AI agents" says Skills integrate with both single-agent and multi-agent architectures. In a single-agent system they extend the agent's baseline capabilities. In a multi-agent system each agent can be configured with skills that match its specialization: a financial analysis agent might use risk assessment skills, while a customer support agent uses CRM integration skills. Because Skills are modular, the lead's team can update one independently without rewriting agent logic, share it across multiple agents, and add capabilities as the organization's needs change.